Nearly tripling the price of an attempt, from $1.38 to $4.11 USD, lifted the solve rate by 2.7 points, from 88.4% to 91.1%, on the 370 repository tasks of Anthropic's internal agentic-coding benchmark. The higher score comes from a single attempt per task with 369 tasks scored, because one failed a setup check, while the lower score draws on five attempts per task. That step was Claude Opus 5.5, working alone, moving from `high` to `xhigh` effort.